# Questions about MCP keys and the policy they produce

Claude Desktop on 3P turns several MCP-related keys into Claude Code managed settings for Code sessions. This managed policy outranks user and project settings, and a separately deployed Claude Code policy can replace it.

**What does `managedMcpServers` add besides servers?**
If at least one entry isn't `policy-only`, it sets `strictPluginOnlyCustomization` to `["mcp"]`. Each server's per-tool `toolPolicy` also becomes rules on `mcp__<server>__<tool>` names: `blocked` gives `permissions.deny` and `ask` gives `permissions.ask`. A value of `allow` doesn't pre-approve the tool in local Code sessions or in those on an SSH host.

**Can I get that strict setting without listing a server?**
Yes. Put `"mcp"` in the list of the `strictPluginOnlyCustomization` key, and Claude Code's setting becomes `["mcp"]`. The key requires Claude Desktop 19.56994.0 or later. Update all devices first, since on an earlier version it can turn off other settings.

**What happens when `isLocalDevMcpEnabled` is `false`?**
Provided `allowedPluginMcpServers` is unset, sessions receive `allowManagedMcpServersOnly` and an `allowedMcpServers` list that admits remote servers and some of your plugins' local servers. This happens with or without `managedMcpServers`.

**How do I name the plugin servers to admit?**
Use `allowedPluginMcpServers`. It produces an `allowedMcpServers` list of your entries, `allowManagedMcpServersOnly`, and `strictPluginOnlyCustomization` set to `["mcp"]`, and it doesn't depend on `managedMcpServers`.

**How do I name servers to refuse?**
Use `deniedPluginMcpServers`. The app sets a `deniedMcpServers` list holding your entries, whether `allowedPluginMcpServers` is set or not.